Nadia has just deployed a corrected launch script, and a dozen sessions that got stuck under the old one are still listed. She wonders whether to tell everyone to start over.

There is no need. Her university lab's Claude Code self-hosted environment (public beta, available on Team and Enterprise plans) uses on-demand runners started by a `spawn-runner` hook, and stuck sessions can recover once the hook is fixed. What each needs depends on its status in the environment's **Activity** tab on the **Cloud environments** admin page:

* **Queued**: the session gets its next spawn request on its own, so she can leave it alone.
* **Failed**: the session is blocked and stays that way until an Owner selects **Retry** on it or its user sends it a new message.

If Nadia isn't an Owner, she can ask the users of the **Failed** sessions to send a message.